**I put the wrong workspace on an `anthropic_workspace_member` in my Anthropic Terraform config. If I just edit `workspace_id`, Terraform updates the existing membership in place, right?**

No, that edit causes a replacement. In the Anthropic Terraform provider (`anthropics/anthropic`, currently in public beta), the `workspace_id` argument of `anthropic_workspace_member`, which holds the ID of the Workspace, cannot be updated in place. Changing it makes Terraform destroy the resource and create it again with the new value.

The same rule covers `user_id`, the ID of the User. Pointing the block at a different person destroys the existing membership resource and re-creates it. Expect a destroy followed by a re-create whenever either of these two IDs changes.